A bike shop's repair advisor routes each chat to an Opus, Sonnet or Haiku model, all with thinking enabled. Its developer finds that chats of similar length fill up at different speeds and wants a lookup table that explains why.

The missing column is whether the Claude API keeps thinking blocks (Claude's reasoning output) from previous assistant turns. The defaults are:

| Family | Kept by default | Stripped automatically |
|---|---|---|
| Opus | Claude Opus 4.5 and later | Earlier Opus models |
| Sonnet | Claude Sonnet 4.6 and later | Earlier Sonnet models |
| Haiku | Claude Haiku 5.5 | All Haiku models through Claude Haiku 4.5 |

Kept blocks count toward the context window like any other input tokens, so the router should include past reasoning in its size estimate for models in the middle column. Thinking block clearing changes the default in either direction.